# Troubleshooting: Enterprise Admin Console hooks don't run in Claude Code

**Symptom:** You saved `hooks` in the Claude Code JSON of the Enterprise Admin Console, but a developer's Claude Code in the terminal runs without them.

**First check.** Have the developer start Claude Code again and run `/status`. The row labeled **Managed settings (remote)** names which of `hooks` and `statusLine` Claude Code took from the console. Then consider these causes, which aren't the only possible ones.

**A settings error appears at each start.** One `PreToolUse` hook with a value that Claude Code can't read keeps all of your hooks from loading. The developer sees the error and can continue working without them. In this state `/status` still names `hooks`, so trust the error over the row. Correct the value. If your organization has a parent organization, try hooks in a single group's policy before you apply them widely.

**The version is too old.** Releases before Claude Code 2.1.336 skip `hooks` and `statusLine` while still using your connection. Set `requiredMinimumVersion` in the computer's managed settings so that they can't start.

**The computer's managed settings don't name your organization.** If the computer has Claude Code managed settings that omit your organization, Claude Code ignores your console completely, both in the terminal and in VS Code.

**The gateway's settings took over.** This happens when **Gateway-managed Claude Code** is on with **Interactive sign-in** and there is no identity provider. Once a developer runs `/login` in Claude Code, the gateway's own settings apply, and neither `hooks` nor `statusLine` applies on any computer.